`IsError = true` on a `BetaManagedAgentsUserCustomToolResultEventParams` tells a Claude Managed Agents (beta) session that a custom tool failed. The C# pattern sets it by catching the exception from `RunCustomTool`, the function you write to execute the tool, and sending a message with the tool name and exception text. The agent reads that message.

```csharp
string text;
bool failed = false;
try { text = RunCustomTool(call.Name, call.Input); }
catch (Exception ex) { (text, failed) = ($"{call.Name} failed: {ex.Message}", true); }
await client.Beta.Sessions.Events.Send(session.ID, new()
{
    Events = [new BetaManagedAgentsUserCustomToolResultEventParams
    {
        CustomToolUseID = call.ID,
        Content = [new BetaManagedAgentsTextBlock { Text = string.IsNullOrEmpty(text) ? "(no output)" : text }],
        IsError = failed,
    }],
});
```